Claude Fable 5.2 and Claude Opus 5.6 have matching platform coverage for classifier refusals in the Messages API, meaning responses that a safety classifier ends before any output or partway through. Both models are listed on Amazon Bedrock (bedrock-runtime), Claude Platform on AWS, Claude Models on Google Cloud and Microsoft Foundry (hosted on Anthropic), with the status Available. Two platforms list neither of them: Amazon Bedrock, which is a separate entry from the bedrock-runtime one, and Microsoft Foundry (hosted on Azure).